Sending a closing status report to the counterparty or to broader business teams can waive privilege, because the report is built from the purchase agreement, diligence findings and internal deal records and carries their privilege and confidentiality status. For that reason the recipients should be confirmed before it goes out. Anthropic's claude-for-legal corporate-legal plugin prints this warning near the top of the "what's blocking" report, below a work-product header that varies with the user's role. That report is Mode 4 of the closing-checklist skill.